# Reading a `bundle_credential` object from the Claude Tag API

A `bundle_credential` describes one credential that a Claude Tag Bundle holds for an outside service. The Claude Tag API (beta, header `experimental-claude-tag-2026-10-21`, Claude Enterprise organizations only) returns one when you create a credential:

```json
{
  "type": "bundle_credential",
  "id": "apc_01SvpyRQK3nN6eH9uhRA7n1q",
  "bundle_id": "capp_011CZkZjLP1cWxj5EtMmdgbq",
  "display_name": "Billing API",
  "allowed_hosts": ["billing.example.com"],
  "path_prefixes": [],
  "auth": {
    "type": "bearer",
    "headers": [{ "name": "Authorization" }]
  },
  "read_only": false,
  "last_used_at": null,
  "created_at": "2026-12-10T09:30:12Z",
  "updated_at": "2026-12-10T09:30:12Z"
}
```

- **`id`** starts with `apc_` and is needed in later requests.
- **`display_name`, `allowed_hosts` and `auth`** reflect what a create request sends: a name, the service's hosts and an object holding the secret (`Auth` in C# and Go). The returned copy omits the secret. For `bearer`, header names appear and header values don't.
- **`path_prefixes`** is empty here. When no path prefixes are sent, the credential covers every path, and Claude can use it with every HTTP method.
- **`read_only`** is `true` for credentials that the API can't update or delete, such as those of a type it can't add. Java and PHP spell it `readOnly`; C# and Go spell it `ReadOnly`.

Fetching a single credential later takes both IDs. In the Python SDK, the credential ID is positional and the Bundle ID is the `bundle_id` keyword:

```python
import anthropic

client = anthropic.Anthropic()

credential = client.beta.organization.claude_tag.bundles.credentials.retrieve(
    "apc_01SvpyRQK3nN6eH9uhRA7n1q",
    bundle_id="capp_011CZkZjLP1cWxj5EtMmdgbq",
)
print(credential.display_name)
```